A new workspace on Claude Platform leaves the organization's existing workspaces and their Developer API keys as they are. One reason to create one is Enterprise Frontier Safeguards (EFS), the beta Zero Data Retention offering for eligible organizations using Claude's most capable models. Since EFS applies to every request in a workspace, a separate workspace can carry the EFS traffic while the older workspaces and keys remain unchanged.